Should a reader ever find two records for one site and day in the claude-for-manufacturing plugin's pulse history, it reports both of them and uses neither. The pulse day record contract says the duplicate cannot occur: `morning-plant-pulse` writes with a `set` by key, and a re-run for the same day overwrites the earlier record. The key in question joins the site and the date, as in `Fairview_2026-08-30`, and is stored in the field `record_key`.